**Building an "edit message" button plus A/B branches. Can I fork a Claude message thread by continuing from an older response ID?**

No. A message thread on the Claude API (beta) is append-only, and each response `id` can be continued just once. The `previous_message_id` you send should always be the thread's latest response `id`, so two branches cannot both grow from one response, and an earlier point cannot be reopened.

For an edit or a branch, start a new thread. Take your own copy of the conversation, change or cut it as needed, and send it in full with `"thread": {"type": "create"}`, along with `system` and `tools`. Later turns on that branch then continue from the new response's `id`.